**Decision Guide: Does the WisdomAI Plugin Fit the Need?**

WisdomAI is a plugin in the Claude marketplace. The four checks below set a team's situation against what the WisdomAI listing claims.

**1. Which layer is missing?** The listing assigns a separate job to each of three layers. Access comes from connectors. Definitions come from catalogs and semantic layers. The WisdomAI harness is the piece that applies access and definitions together at runtime. A team that needs both applied when a question is asked is looking for the third role.

**2. What material can it learn from?** By the listing's account, WisdomAI keeps strengthening its business context from documents, query logs, catalogs, semantic layers, dbt and BI metadata. A team can compare that list with what it already maintains. Catalogs and semantic layers appear in both places, as providers of definitions and as inputs to learning.

**3. Can the data leave the environment?** The listing says WisdomAI works across data platforms, sources and deployment environments, and that this includes running fully on-premises for regulated data that cannot leave the customer's environment. It states that only the answer crosses the customer's firewall, while the harness, the context and query execution remain behind it.

**4. Does the work match the listed uses?** Five uses in Claude are named:

- asking questions of governed business data
- following up in the same line of analysis
- investigating an open-ended question end to end
- tracing an answer to its definitions and sources
- seeing what data and metrics are available to the user